**Results that look too clean to believe**

A finished eval run appears to say that the Claude application cost nothing, answered in no time, or scored identically on every test case. Readings like these are almost never what really happened. In the output they show up as `$0.00` under `cost_usd`, `0.0` under `latency_s`, nothing at all in `usage`, or a column repeating a single value from top to bottom. Accepting them at face value and reporting them is the eval failure mode known as "trusting a zero."